**Q: Beta header for changing effort mid-conversation on the Claude API?**

Use this one:

```
mid-conversation-output-config-2026-07-01
```

It belongs to per-message effort, one of three betas for long conversations that Anthropic announced in the Claude changelog on September 1, 2026. With this beta, a system message that has `output_config.effort` and sits inside `messages` changes the effort for the turns that follow, and the prompt cache is preserved. According to that announcement, the models that support per-message effort on the Claude API are Claude Fable 5.1, Claude Mythos 5.1, and Claude Opus 5.